**Experiment plan: comparing ways to make Claude reason harder mid-conversation**

*Question.* A data-analysis assistant on the Claude API needs deeper reasoning on a few late turns. Four variants will run on Claude Sonnet 5 and Claude Sonnet 5.6, and each has a predictable effect on the prompt cache, because thinking settings and the effort level are part of the prompt that gets cached.

| Variant | Tools and system prompt | Messages |
| --- | --- | --- |
| A. Append per-message effort | Kept | Kept |
| B. Add guidance to the latest user message | Kept | Kept |
| C. Change top-level effort | Sonnet 5: can miss. Sonnet 5.6: kept | Can miss |
| D. Change `thinking.type` or `budget_tokens` | Can miss, depending on the model | Miss |

*Why two models.* Variant C splits by model. On Claude Opus 5, Claude Sonnet 5, Claude Fable 5, Claude Mythos 5 and earlier models, a different top-level effort can miss the cached tools and system prompt along with the messages. Other models hold on to tools and system prompt, yet messages can miss on every model.

*Controls.* One control repeats the request with a value set explicitly to its default. Another changes only `display`. Both should keep the cache for tools, system prompt and messages.

*Cost assumption.* Variants C and D are budgeted as full cache invalidations. That is the safe planning rule for any change to thinking type, budget or top-level effort, even where part of the cache would survive. Variants A and B need no such allowance.